**Two environment variables, one client: credentials in the Claude Admin API**

Administration of a Claude organization can be scripted through the Admin API, which the Python SDK groups under `client.organization`. A client built with no arguments, `anthropic.Anthropic()`, finds its credential in the environment. It reads an Admin API key (a key starting with `sk-ant-admin...`) from `ANTHROPIC_API_KEY`, or an access token from `ANTHROPIC_AUTH_TOKEN`. A simple first call retrieves the organization that the credential belongs to:

```python
import anthropic

client = anthropic.Anthropic()
organization = client.organization.retrieve()
print(organization.id, organization.name)
```

Calls that affect people follow a different pattern. In a Claude Console organization, inviting someone or adding, changing or removing a member is done with an access token that carries the `org:admin` scope, exported as `ANTHROPIC_AUTH_TOKEN`. Exporting the token is not enough on its own. If `ANTHROPIC_API_KEY` also holds a value, both the SDK and the `ant` CLI prefer the key, and the token is never sent. The key variable has to be unset beforehand.

Invitations show why this matters. Inviting a member counts as a sensitive action, and by default a Claude Console organization accepts no credential for it other than an `org:admin` access token:

```python
invite = client.organization.invites.create(email="user@example.com", role="developer")
print(invite.id, invite.email, invite.status, invite.expires_at)
```

The returned invite reports its own ID, the address that it went to, its status and its expiry time.

This invite-and-membership pattern is written for Claude Console organizations. A Claude Enterprise organization handles the same kind of task with the separate User management samples.